TinyFish, a plugin for Claude, organizes its workflow around three core tools. Web search finds relevant pages and news across the public web. Fetch reads web pages and extracts their content. The third tool, the web agent, automates website tasks that static fetching can't reach. Its Claude marketplace listing says these three tools cover the workflow.